Organization analytics are fetched with GET requests under /v1/organizations/analytics/, and the Anthropic Go SDK, anthropic-sdk-go, wraps each of those paths in a resource with a lone `List` method. Among them are resources for usage and cost (Usage, Cost, UsageReport, UserUsageReport, CostReport) and for activity (Summaries, Users, Projects, Apps.Chat.Projects, Connectors, Plugins, Skills, Artifacts). All of these are beta and hang off `client.Beta.Organization.Analytics`.

```go
// client is the SDK client and ctx is a context.Context.
// query is an anthropic.BetaOrganizationAnalyticsSkillListParams value.
page, err := client.Beta.Organization.Analytics.Skills.List(ctx, query)
```